**Q: Adding subagents means more Claude API requests. How could that possibly make my agent faster?**

More requests can finish sooner when they run at the same time. If a task splits into independent pieces, each piece can go to a subagent, which in the Messages API is a separate request with its own `messages` array. Send the pieces together and they run in parallel, so the task waits only for the slowest one. Consider an agent that needs three facts from a claim record before deciding. Looking them up one turn at a time means three waits in a row, while three subagents sent side by side cost a single wait, set by whichever finishes last. The benefit depends on the pieces being independent of each other.